`permissions.blockWritesOutsideWorkingDirectories`, a Claude Code key for v2.1.314 or later, has no value by default. Left unset, it lets your permission mode decide what happens to writes outside the working directories. One condition activates the block without the key being set: Claude Code being unable to read the `permissions` object in your managed settings, which are the settings your organization deploys. The block is on for as long as that object can't be read.